The Claude sign-in button, part of the Claude Platform OAuth beta, lets a user start signing in to an application with Claude. Its place is beside whatever other sign-in options the application already offers. For example, on a login page that lists several ways to sign in, a button reading "Sign in with Claude" goes next to those existing choices.